**A 503 caused by a revoked encryption key**

Revoking a customer-managed key, or otherwise making it unusable, changes how the Claude Enterprise Compliance API answers `GET /v1/compliance/apps/sessions/local/{session_id}/messages`. The response is 503 Service Unavailable instead of a transcript with per-message placeholders for the encrypted content. A placeholder reason has been set aside for this situation, though no response uses it today. Handle the 503 now, and for forward compatibility also accept a `provenance.reason` of `cmek_key_revoked`.